`allowed_domains` on a Claude Managed Agents web tool, like `blocked_domains`, expects plain ASCII hostnames such as `example.com`. Matching ignores letter case, and one trailing `/` is disregarded. The following forms are invalid for `web_search` and `web_fetch`:

- `https://example.com`, which has a scheme.
- `example.com:443`, which has a port.
- `*.example.com`, which has a wildcard.
- Any name with non-ASCII characters, which has to be written in Punycode, the encoding with the `xn--` prefix.